**Q: I'm writing error handling for Claude API calls and want one branch per workspace problem. Can the HTTP status alone tell them apart?**

Largely, yes. The `anthropic-workspace-id` header names the workspace that a request runs in, and its failures fall into three statuses:

- **400 `invalid_request_error`:** The header's value isn't a valid workspace ID, or a Developer API key scoped to the organization sent no header at all. Read the message to separate these two cases.
- **404 `not_found_error`:** The named workspace is outside the key's reach. It may not exist, or the key may work only in another workspace.
- **403 `permission_error`:** The key's owner has a role in that workspace that doesn't allow the request.

So a 400 points to the header, a 404 to the key's reach, and a 403 to the owner's role.